**Retiring a memory store: archive or delete**

A memory store that is no longer needed on Claude Models on Google Cloud (Anthropic managed) can be archived or deleted, and the two actions are authorized separately. Archiving uses `POST /v1/memory_stores/{memory_store_id}/archive` with `memoryStores.archive`, and deletion uses `DELETE /v1/memory_stores/{memory_store_id}` with `memoryStores.delete`. Earlier in its life, the store is made with `POST /v1/memory_stores` under `memoryStores.create` and modified with `POST /v1/memory_stores/{memory_store_id}` under `memoryStores.update`. The Admin and User roles cover every one of these steps.